**Q: I spotted a typo on our "Plant setup" page from Claude for Manufacturing. The page is the master copy, so I can fix it right there, correct?**

That has it backwards. In Claude for Manufacturing the plant setup file and the plant rates file are authoritative, not the pages. Each private page, `Plant setup: <company>` and `Plant rates: <company>`, carries its file byte for byte along with a readable view. That view is rebuilt by `plant_setup.py render` and is never edited by hand. The source of truth for your setup is the Markdown file at `profile_path`, and for your rates it is the file at `rates_path`.